Midway through a refactor, Jonas decides that one of his parallel Claude sessions needs a different level of supervision. He is about to stop it and launch a replacement.

A keystroke does the job. In Claude Code's agent teams, where a lead session spawns teammates, `Shift+Tab` cycles a running teammate's permission mode. Where to press it depends on the display mode. For a split-pane teammate, Jonas presses it in that teammate's pane. For an in-process teammate, he selects it in the agent panel with the arrow keys, presses Enter to view its session, and presses `Shift+Tab` there; the teammate checks its mode when it starts its next turn.

One caution applies: an in-process teammate can run in the lead's mode instead of the one selected. Agent teams are experimental and disabled until `CLAUDE_CODE_EXPERIMENTAL_AGENT_TEAMS=1` is set.